Using her personal key, a new hire at a font foundry tries to remove an outdated address that receives Anthropic's notifications for the licensing assistant. The request comes back as a `403`, and she starts guessing what access to ask for.

No guessing is needed. These addresses are organization webhook endpoints, a beta feature of the Claude API managed under `/v1/organizations/webhooks`. When the account's role lacks the permission that a request requires, the API returns a `403` and the error names the missing permission. She can copy that name into her message to an administrator.

With a personal key, a service account key or an `org:admin` access token, the organization role decides what is allowed. Listing and getting endpoints needs `developer` or `admin`. Creating, updating, deleting or replacing a signing secret needs `admin`. An `org:admin` token scoped to a workspace other than the default workspace can't make any of these requests.